Prices appear in two FactSet tool names available to Claude, `FactSet_GlobalPrices` and `FactSet_BondPrices`. On the same tool list are `FactSet_EstimatesConsensus`, `FactSet_Fundamentals`, `FactSet_Macroeconomics` and `FactSet_Metrics`. These six are part of a larger group of 24 tools for reaching FactSet's financial data and analytics, published in the Claude marketplace under the name FactSet AI-Ready Data.